# Quick reference: self-service or contact Anthropic in Claude for Government

The **Organizations** page in Claude for Government serves tenant administrators, who create and oversee the organizations within their agency's deployment. An organization is a workspace of users and seats, and a billing account is the credit and seat pool that funds it. Some organization tasks are self-service, and others go through Anthropic.

| Task | How it is done |
|---|---|
| See every organization in the tenant | Organizations page |
| Open an organization's admin view | Organizations page |
| Add an organization and get it ready for people | Start on the Organizations page |
| Get addresses to email the tenant or one organization | **Copy user email addresses**, at the top of the Organizations page |
| Grant or remove the Primary Owner role | The organization's **Users** page, unless the organization manages its own billing account |
| Rename an organization | Contact Anthropic |
| Change an organization's billing account after creation | Contact Anthropic |
| Use a billing account that isn't listed when adding an organization | Contact Anthropic |
| Retire an organization | Contact Anthropic to have it deactivated |

Two rows need a closer look. **Copy user email addresses** opens a page that lists addresses for the whole tenant and for each organization, and it leaves out deactivated users. Retirement happens through deactivation because an organization cannot be deleted from the Organizations page, so a tenant administrator who no longer needs one asks Anthropic to deactivate it.